**Questions a support team asks before a Linked billing app is rebranded**

Suppose a company gives its live Linked billing app a new name and logo. Linked billing, part of the Claude Platform OAuth beta, lets customers link their organizations to an app that bills requests to them. These answers assume Anthropic doesn't invoice the company for API usage; with invoiced billing, no change starts a review.

*Can new customers keep signing up?*
Not freely. Editing a live app's name, logo, homepage, or redirect URIs sends it to review, and until Anthropic approves, new connections are limited to test users, the people on the app's **Test users** list. A rejection leaves that limit in place.

*Do existing customers lose service?*
No. Anyone already linked stays linked, and requests billed to them continue to work.

*Should we suggest unlinking and relinking as a fix during this period?*
Avoid it. A customer who unlinks can link again only through someone on the **Test users** list. Adjusting a spend cap in this window follows the rules for caps while testing.

*When will customers see the new name?*
As soon as the Claude Console saves it, which is before the review finishes. The status shows **In review** in the meantime.

*How does the logo get replaced on an **Active** app?*
Upload or remove it on the **Appearance** tab. A dialog box opens, and **Send to review** commits the change. Canceling keeps the old logo.

*Who hears the outcome?*
Anthropic usually emails whoever saved the change.

*Engineering also wants to adjust permissions. Does that trigger a review?*
It doesn't. Changes to permissions or client authentication start no review.